Stock prices, news and basic company information each have a named tool in one Claude plugin: `get_stock_price`, `get_news` and `get_company_facts`. Economy-wide figures have two more, `get_interest_rates` and `get_macro_data`. Together these five make up the company, market and macro tools of Financial Datasets, the Claude marketplace plugin with the tagline "Access stock market data".